**Earlier-turn thinking and input billing on Claude Sonnet 5.6**

Thinking from earlier turns remains in context on Claude Sonnet 5.6, and the Messages API bills it as input. Long conversations can become more expensive for this reason. The change arrives together with a benefit for developers coming from Claude Sonnet 4.5, Claude Sonnet 4 or Claude Haiku 4.5: both the context window and the output limit of Claude Sonnet 5.6 are larger than on those models.